**No workspace ever touched this bucket, yet my delete call fails with `external_storage_in_workspace_policy`. What's holding it?**

Your organization's policy lists the bucket. When you delete an External Storage through the Admin API, that value in `error.details.error_code` points to the policy entry. An External Storage is Anthropic's record of a bucket, such as one in Google Cloud Storage, that you registered for customer-owned storage in Enterprise Frontier Safeguards (beta).

You can fix this yourself. Open the Claude Console, remove the bucket from the policy, and send the delete request again. Don't confuse it with `external_storage_in_use`, which means a workspace has used the bucket and calls for your Anthropic account team.